**Troubleshooting: raising effort on a Claude model did not help**

*Symptom.* You are searching Claude model and effort combinations for the cheapest one that passes your eval. You stepped a model up to a higher effort level, and the score stayed flat, dropped, or rose only slightly.

*Check 1: did thinking change?* Compare realized thinking tokens between the lower-effort run and the higher-effort run. If they are unchanged, the effort dial is dead for that model family. Every further step up is the same cell at a higher price. Treat that model's row of effort settings as exhausted, and do not credit the step with any score movement.

*Check 2: is the difference just sampling?* One eval pass can swing several points with nothing changed. A recorded small-set case showed roughly 8 points of swing, ±6 across repeats. Use a single run as pass/fail evidence only. For diagnosis, look at the per-case telemetry: thinking tokens, output tokens and tool rounds. Those readings hold up on one run where small score gaps do not.

*Check 3: did you assume more effort always scores higher?* Effort curves belong to each model family and are not always monotonic. In one measured family, medium effort beat high. In another measured case the score curve had a knee, a bend in the middle of the range that is invisible if you sample only the lowest and highest settings. A curve measured on one Claude family should therefore be re-measured on another, and a drop at higher effort is not automatically a harness bug.